Gwen, the office manager at a veterinary clinic, has put off documenting the supply reordering routine for months because her notes are a jumble and she feels she should tidy them first. The `/process-doc` skill in Anthropic's Operations plugin says that isn't needed. Its first tip is "Start messy", and it reads: "You don't need a perfect description. Tell me how it works today and I'll structure it." The user supplies an account of the current process, and the skill has Claude structure it into a standard operating procedure (SOP). Gwen can pass her rough description straight to the command:

```
/process-doc we check the shelves on Mondays, someone texts me what's low, and I order when I get a minute
```